Sixty days to the covered entity, 60 days from the covered entity to HHS, and a 500+ threshold for media: these are the HITECH breach notification figures that a Data Processing Agreement should align with when a HIPAA covered entity or business associate holds protected health information. The agreement also needs a permitted-uses clause and a Business Associate Agreement (BAA), integrated or layered on per 45 C.F.R. § 164.504(e), that flows down to subcontractors. A commercial agreement lacking that flow-down for such data counts as a defect. These positions are stated by the privacy-legal plugin's dpa-review skill in Anthropic's claude-for-legal GitHub repository.